**Q: I've heard Zoom has sample code on GitHub for Linux meeting bots, one repo for raw recording and another for headless use. Is that accurate, and where are they?**

That is accurate. The `meeting-sdk/linux` skill in the Zoom plugin (anthropics/knowledge-work-plugins) links two sample repositories under Zoom's GitHub organization. For raw recording it points to `zoom/meetingsdk-linux-raw-recording-sample`, at https://github.com/zoom/meetingsdk-linux-raw-recording-sample. For headless bots it points to `zoom/meetingsdk-headless-linux-sample`, at https://github.com/zoom/meetingsdk-headless-linux-sample. Next to the samples, the skill lists the official Meeting SDK for Linux documentation at https://developers.zoom.us/docs/meeting-sdk/linux/ and the API reference at https://marketplacefront.zoom.us/sdk/meeting/linux/.